**Q: We keep our leads in a messy spreadsheet and don't have HubSpot, so I figure the lead-triage skill is no use to us?**

It still works. The lead-triage skill in Anthropic's Small Business plugin includes a "No HubSpot?" path: the owner pastes or uploads the lead list, and either a CSV export or a rough list is accepted.

According to the skill, scoring and talking points run the same as they do with HubSpot. The difference is in delivery, since the ranked call list comes back as chat plus a file instead of being written to the CRM. Claude is told to take this same path when HubSpot is not installed, not connected or returning errors, saying so plainly and carrying on with the list the owner supplies.